MCP, the Model Context Protocol, has two roles. MCP servers expose data and capabilities, and MCP clients connect to those servers; Claude is one example of a client. Because the protocol is standardized, developers build against that single protocol and do not have to write a custom integration for every data source they want to connect.